**Q: I attached a memory store to a Claude Managed Agents session that runs in our self-hosted sandbox. Where do the memory contents actually live?**

They remain stored by Anthropic. For the session, the contents of an attached memory store are copied to your sandbox, so the agent works with them there, but self-hosting doesn't move the store itself onto your servers.

What a self-hosted sandbox does keep on infrastructure you control is tool execution and the sandbox filesystem. Model requests are a separate matter again: the geography serving them comes from `inference_geo` in the agent's model configuration, a per-session override at session creation, or, when nothing is pinned, the workspace's default inference geo. Managed Agents also respects the workspace geo configured in the Claude Console.